In her first week at a dairy cooperative, a trainee opens an order in Infor M3 and finds a code she cannot read beside a status she has never seen. Her colleagues are busy, and she has just this one question.

The `m3-foundation` component of the Infor Industry AI for Claude plugin fits that need. According to the plugin's Claude marketplace listing, it answers single Infor M3 questions and actions for any role, and it gets new users started with Infor Industry AI. Among the things it explains are the meanings of statuses, action messages, warning codes and credit-stop codes.

Because it serves any role, it applies to the trainee whichever department she joins, unlike the plugin's three other components, which are built around the buyer, the production planner and the customer service rep. The plugin requires the M3 connector (M3 BE MCP).